Before a broker-dealer rolls out a new integration, its IT lead, Kenji, writes training material. He wants the exact names of the actions that put new information into the firm's client system from Claude.

That system is Wealthbox, a CRM (customer relationship management software) for financial advisors and wealth management firms. The Wealthbox connector's listing in the Claude marketplace shows its tools by name. Those for creating and adding records include:

- AddRelatedContact
- AddTag
- CreateComment
- CreateContact
- CreateCustomObject
- CreateEvent
- CreateNote
- CreateOpportunity
- CreateProject
- CreateTag
- CreateTask
- CreateWorkflow

Kenji can group these twelve by prefix. Two begin with Add, for related contacts and tags. Ten begin with Create, covering comments, contacts, custom objects, events, notes, opportunities, projects, tags, tasks and workflows. Tags appear under both prefixes, as AddTag and CreateTag.